**Instantiating the six steps in the feasibility prompt**

The feasibility prompt (00) in Anthropic's Claude Code Migration Kit has Claude instantiate the kit's six migration steps for the surveyed repository. For each step, the report says what it concretely means there and which kit prompt runs it, with blanks filled in using the repo's paths and units of work. Where a step needs analysis that cannot be done read-only, the filled-in prompt is the answer, not a guess. Cost is written as a visible multiplication, units of work × per-unit estimate, or as the word "unknown."